Overnight, Google Kubernetes Engine (GKE) upgraded the cluster behind a museum's collection-cataloging agents to 1.37.2-gke.1325000. Now no sandbox starts, and the developer, who had postponed the API migration, is about to begin it in a hurry.

That is the wrong first step. Self-hosted Claude Managed Agents gives each session a sandbox pod through the Agent Sandbox add-on, and GKE 1.37.2-gke.1325000 or later removes the add-on's `v1alpha1` API. Without the move to `v1beta1`, no sandbox starts. On these GKE versions, a cluster or sandbox chart install that still shows `v1alpha1` needs the cluster recovery procedure. Don't start with the move.

To confirm the diagnosis, print the stored versions:

```bash
kubectl get crd sandboxes.agents.x-k8s.io -o jsonpath='{.status.storedVersions}'
```

Repeat for `sandboxclaims`, `sandboxtemplates`, and `sandboxwarmpools`, each followed by `.extensions.agents.x-k8s.io`, and read the `SandboxTemplate` API version in each environment's Helm manifest.